**Q: Why did Quillit pick Claude?**

A: Anthropic's case study says Quillit, Civicom's product for qualitative market researchers, selected Claude after extensive evaluation, and it highlights two reasons. Anthropic's emphasis on data ethics and governance aligned with the strict content analysis requirements of Quillit's clients. Claude's benchmark performance on multi-task learning and its reasoning capabilities also proved superior for Quillit's use cases. Jason Deniega, Product Manager at Quillit, put the first reason in his own words: "Anthropic's emphasis on data ethics and governance for Claude models aligned with our clients' expectations."